In Claude Cowork, according to Tribe AI's Brand Voice plugin, the agent runs from a plugin cache directory and not from the user's project. A path resolved relative to the agent's current working directory would therefore point somewhere other than the user's working folder, which is where `.claude/brand-voice-guidelines.md` belongs. For that reason, Claude is told not to use such a relative path when saving the output of `/brand-voice:generate-guidelines`.